**Q: Surely the Claude Code Analytics API takes an "Analytics API key"? The names match, so I asked our claude.ai primary owner to make me one.**

A: The names are misleading here. The Claude Code Analytics API is part of the Admin API, and you call it with a Console Admin API key, which looks like `sk-ant-admin01-...`. An organization admin creates that key on the Admin keys page in the Claude Console (https://platform.claude.com/keys/admin-keys).

The Analytics API key that a primary owner creates in claude.ai is the credential for a separate product, the Claude Enterprise Analytics API. A Console Admin API key cannot call that Enterprise API, so an organization that uses both the Claude Platform and Claude Enterprise can provision both keys and use each API for its own data.